An engineer at a kiosk maker receives each video frame as one flat byte buffer and must work out where the three components of a given pixel are stored.

The YUV420 conversion sample in the Video SDK Windows guide of the partner-built Zoom plugin (Anthropic's knowledge-work-plugins repository) treats the buffer as three planes in sequence. Y is read at `y * width + x`. The chroma index, used for both U and V, halves the row, the column and the width. The U plane starts at offset `width * height`, and the V plane starts after it at `width * height + (width/2)*(height/2)`:

```cpp
int yIndex = y * width + x;
int uvIndex = (y / 2) * (width / 2) + (x / 2);

int Y = yuvData[yIndex];
int U = yuvData[width * height + uvIndex];
int V = yuvData[width * height + (width/2)*(height/2) + uvIndex];
```

These lines run inside a loop over every `y` and `x` in the frame.